After registering an OpenTelemetry collector with the Claude API, an admin may want to confirm how trace export ended up configured: whether traces are on, what the spans hold, which URL receives them and how much content one span may carry. All four answers sit together in the response to the beta call `POST /v1/organizations/telemetry_destinations`. The returned `BetaTelemetryDestination` object keeps them under `traces`, as `traces.enabled`, `traces.content_mode`, `traces.endpoint_url` and `traces.max_content_bytes`.